Surbhi Bansal and Luca Chang wrote the Standards Track proposal that brought a task primitive to the Model Context Protocol (MCP). They aimed to improve support for task-based workflows, in which a client makes a call now and fetches its result later. Created on 2025-10-20 without a sponsor, the document carries the title "Tasks" and the number SEP-1686, and its status is Final.